**Permission rules in Claude Code 2.1.319: when deny and ask take precedence**

Claude Code, Anthropic's agentic coding tool, decides whether a tool call may run by consulting permission rules. An allow rule lets a call through, an ask rule prompts the user, and a deny rule refuses the call. Version 2.1.319 changed how these rules interact in several places.

The first case is an overlap between two rules. A session can hold an ask rule for one exact Bash or PowerShell command while a broader deny rule also covers that command. Since 2.1.319 the command is refused and the user is not asked. The same release made the Bash tool request permission before running `which` with flags outside a lookup/display set.

The second case is Monitor's WebSocket watch, which now follows a rule written for every Bash command. When that rule is a deny, the watch is refused. When it is an ask, the prompt is no longer skipped by an allow on Monitor, by bypass mode or by auto mode.

The third case arises when a cloud session moves to a new worker. If the session's deny and ask rules cannot all be kept across the move, its session-scoped allow rules are dropped. The user may therefore be asked for permission again.

Auto mode received a related change about who controls a setting. Its server-side check, once a user has switched it off outside the project, can no longer be switched back on by a project's settings files or by a plugin.